**Is studying Claude's orchestration mode example wasted effort if we'd throw it all away for production?**

You would keep the design. Four patterns in the Python example carry over unchanged: the mode reminders (mid-conversation system messages that announce, refresh and end the mode), the standing consent written into the orchestration tool's description, journaling, and the verification wave that tries to refute each subagent's result. What gets more robust is the execution substrate around them. Typical additions are sandboxed orchestration scripts, a durable journal store in place of the local JSON file, and a session-wide hard cap on subagents. The unsandboxed bash tool also needs sandboxing before wider use. The reminders depend on a model and platform that support mid-conversation system messages.